**Three advisor changes that invalidate thinking blocks**

Thinking blocks already in a Claude API conversation become invalid when the beta advisor tool is removed, when its `model` changes, or when its `caching` changes, since each is an edit to `tools`. On Claude Opus 5.6, Claude Sonnet 5.6, Claude Fable 5.2 and Claude Mythos 5.2, all accounts are subject to the history-editing check, and wherever that check is enforced such a request gets a 400. The exception needs a setting that starts with the edited request and stays on all requests after it: `thinking.block_binding.prefix_mismatch_behavior` set to `"drop_block"`, under beta `thinking-binding-controls-2026-08-01`.